Due diligence findings, financial analysis, and deal terms can be combined into one structured document for the investment committee (IC) that approves a private equity deal. Within the Private Equity plugin in the Claude marketplace, drafting that professional, committee-ready memo is assigned to the skill called `ic-memo`.